No particular person's or customer's behavior is analyzed when Anthropic conducts research or studies aggregate product usage with its privacy-preserving analysis system. Every insight from such work concerns broad patterns in the aggregate only. The system that works this way is Clio, in its research and aggregate-analysis uses. Anthropic's separate version of Clio for improving safety systems differs, since its results can be traced back to individual accounts.